**Authenticating Create User Profile on Google Cloud (Anthropic managed)**

Create User Profile on Google Cloud (Anthropic managed), the call that registers a platform's end customer, authenticates with a Google access token instead of an Anthropic API key. The curl request places the token in the `Authorization` header as a bearer value, produced inline by a `gcloud` command.

```bash
curl https://claude.googleapis.com/v1/projects/$ANTHROPIC_GOOGLE_CLOUD_PROJECT/locations/global/claudeOrganization/invoke/v1/user_profiles \
    -H 'Content-Type: application/json' \
    -H 'anthropic-version: 2026-10-21' \
    -H "Authorization: Bearer $(gcloud auth application-default print-access-token)" \
    -d '{"metadata": {}, "name": "Example User"}'
```